**Q: I want to dig into how a company puts its money to work and what it hands back to shareholders. Does the Daloopa plugin for Claude have anything for that?**

It does: the `capital-allocation` skill. According to the Daloopa plugin's listing in the Claude marketplace, the skill is a "Deep dive into capital deployment, buybacks, dividends, and shareholder yield."

Those four topics line up with both halves of the question. Capital deployment is how a company puts its funds to use. Buybacks are repurchases of the company's own shares, dividends are payouts to shareholders, and shareholder yield measures what is returned to shareholders relative to the company's market value. `capital-allocation` is one of the six skills that the Daloopa listing includes.